Reconstructing an AI security server outage from logs has limits in a Claude Enterprise organization that uses Inference hooks. You can see that the circuit breaker tripped, provided the Compliance API is enabled, but no entry shows it resetting by itself, whichever mode is selected. Individual requests made while the breaker was tripped are missing too, since the single trip activity represents that whole period. Both gaps are part of how the Activity Feed records Inference hooks.